**Q: Will MCP issuer validation break my build?**

It isn't meant to. SEP-2468, the Model Context Protocol (MCP) proposal created 2026-03-25 that requires clients to validate the `iss` (issuer) parameter, expects SDKs to widen their authorization callback signatures additively. The example it gives is an optional `iss` argument, which lets existing call sites keep compiling unchanged.

Compiling is not the same as working at runtime, though. If your authorization server advertises `authorization_response_iss_parameter_supported: true` and your callback still omits `iss`, the flow is rejected until you extract `iss` from the redirect URI along with `code`. The SEP is a Final historical record, and the current MCP specification governs present requirements.